**`attachment`, `text`, and `tool_result`: where Inference hooks put document text**

Three content block types can carry document text in an Inference hooks transcript: `attachment`, `text`, and `tool_result`. An AI security server, the HTTPS service that returns allow or deny verdicts, should check all three. One case limits what is visible. If Claude gets only an attachment's file path, the transcript holds only the text that tools return from the file. Inference hooks are available only to Claude Enterprise organizations.